**Effectiveness Versus Efficiency in Cox Communications' AI Plans**

Mark Greatrex, president of Cox Communications, drew a distinction between two sources of AI value in a Q&A with Anthropic published June 25, 2026.

| | Effectiveness | Efficiency |
|---|---|---|
| What it refers to | Volume and revenue growth | Cost savings |
| Greatrex's expectation | 70 to 80% of the value | The smaller share |

The percentage was his expectation and not a measured result. His reasoning rested on margins: Cox sells high-margin services, so if the company can drive volume and revenue growth, he said, that "will dwarf any cost savings." He named demand generation and sales conversion as what he was looking for.

Greatrex called finding new sources of profitable growth one of the toughest challenges. Restarting growth in the core business, whether residential broadband, wireless and video, or commercial services, "would be huge," he said.

Eric Pace, Cox's Head of AI, described two projects that concern customers and sales. The first, The Cube, uses Claude as a layer above classic machine learning. According to Pace, that layer takes a prediction of churn (customers leaving), extends it, makes it situational and context-aware, and sets out every situation in which the churn must be treated, since scenarios call for different handling.

The second was still being built: a prospect-to-order agentic function for business-to-business (B2B) marketing that runs the full lifecycle against an entire segment. Pace called it the moment that proves the investment paid off, and said humans would audit the right parts of the flow without being at the helm.